**Q: Simplest recovery plan I can think of: after a reconnect, rerun every call that has no result. Any problem with that?**

It would repeat work you already began. With async tools in Claude Managed Agents (beta, header `managed-agents-2026-04-01`), your client should keep its own record of the calls it started. Once you've filtered the history down to pending calls, compare them with that record, and don't start a recorded call again.

A recorded call has two possible endings. If the work is still going or has finished, send its result when you have it. If the work was lost, for instance a database migration whose process disappeared, send an error result that says the outcome is unknown.